**Our Bedrock charges for Claude Code came in higher than I budgeted. Nobody on the team chose a model, so I assumed we were paying Sonnet prices. What's going on?**

Leaving the model unset means paying the Opus rate. When you don't pin a primary model for Claude Code on Amazon Bedrock, the built-in default is Opus 5.6 (on the Invoke API, your region can keep you on an older version), and Opus models have a higher per-token price than Sonnet models.

One way to make Sonnet the primary model is to set `ANTHROPIC_MODEL` to a full Sonnet model ID:

```bash
export ANTHROPIC_MODEL='us.anthropic.claude-sonnet-4-6'
```